**I figure I have to finish the whole Migration to AWS workflow in one sitting or start over. True?**

No, you can stop and come back. The Migration to AWS plugin, listed in the Claude plugin marketplace on claude.com, tracks progress across sessions. It does so in timestamped migration directories, which let you resume where you left off. If you end a session partway through the five phases (Discover, Clarify, Design, Estimate and Execute) of a Google Cloud to AWS migration, a later session can continue from the tracked progress without your having to begin again.